The new value is saved, the logs are exported, and a DevOps contractor for a ferry operator needs the timetable assistant's servers to pick up the change. They run self-hosted Claude Managed Agents and are replacing the sample server API key ahead of an upgrade from 0.17.0 or earlier.

On Kubernetes, scale the server's Deployment to zero, wait until its pods are gone, and scale it back up. If a tool such as Argo CD manages the deployment, its automated sync must be off before the procedure begins, or it can undo edits and restart stopped components. Keep it off until everything runs again and the tool's source matches what was deployed.

On Docker Compose, run `docker compose up -d` in the running release's Compose directory, which is the new directory after an upgrade.

Finally, hand clients the key, then start them and your own workers.